Claude Fable 5.2's migration checklist, for code coming from Claude Fable 5.1, picks up after the model ID becomes `claude-fable-5-2`. It has five entries:

1. History edits: test code that builds `messages` itself against the prefix check.
2. Model switches: see which router or fallback moves keep the reasoning.
3. Computer use: declare `computer_toolset_20260801` in place of `computer_20251124` everywhere except Amazon Bedrock.
4. Advisor tool: give a Claude Fable 5.2 executor an advisor of `claude-fable-5-2` or `claude-mythos-5-2`.
5. Evals: run them again, with an effort sweep beginning at `high`, the default.